`zoom-webhooks`, `zoom-rest-api` and `zoom-mcp` are the three skills that the Recording & Transcription use case of the Zoom plugin for Claude lists as needed. The first, `zoom-webhooks`, receives `recording.completed` events. The second, `zoom-rest-api`, downloads recordings and transcripts. Both of these are labeled pipeline mode. The third, `zoom-mcp`, is labeled agent mode and handles AI-driven retrieval of transcripts and summaries.